**Finding the most recently created external key config**

To locate the newest external key config in an organization, look at the top of the first page of results, because the Claude API sorts this listing by creation time with the latest entries first. The oldest config sits at the end of the final page. This newest-first ordering belongs to `GET /v1/organizations/external_keys`, the endpoint known as List External Keys.